**`cost.list` with three dimensions: row layout per model (Python SDK)**

`client.beta.organization.analytics.cost.list`, part of Claude Platform's beta Usage and Cost Analytics API, returns a fixed pattern when grouped by model, cost type, and token type. Each model gets five rows whose `cost_type` is `tokens`, one per token type such as `cache_read_input_tokens`, and single rows for `web_search`, `code_execution`, and `session_usage`.

```python
client = anthropic.Anthropic()

rows = client.beta.organization.analytics.cost.list(
    starting_at="2026-09-01T00:00:00Z",
    ending_at="2026-10-01T00:00:00Z",
    group_by=["model", "cost_type", "token_type"],
)

for row in rows:
    print(row.group.model, row.group.cost_type, row.group.token_type, row.cost.amount)
```

`row.cost.amount` is a string in cents.